# Troubleshooting: a Claude Code hook is configured but never runs

**Symptom.** You added a hook, a command that Claude Code runs on a lifecycle event, and it never executes.

**Check 1: Is the hook registered?** Type `/hooks` at the Claude Code prompt to open the hooks browser, and confirm that the hook is listed under the event you intended. A hook defined in managed settings needs a different test: check that the policy is in force.

**Check 2: Was the edit loaded?** Changes to settings files are normally picked up automatically. When a few seconds pass and the hook still isn't in the menu, the file watcher may have missed the change. Restart the session to force a reload.

**Check 3: Does the hook live in a skill?** Hooks declared in a skill's frontmatter stay out of `/hooks` until that skill has been invoked in the session. Invoke the skill yourself or ask Claude to, then open `/hooks` again. If the hook remains absent, look for other causes, such as frontmatter that didn't parse or one of the limits on skill hooks.

**Check 4: Does the matcher fit?** The matcher is the pattern compared with the tool name, and it is case-sensitive. It has to match the name exactly, so `bash` won't match the `Bash` tool.

**Check 5: Is it the right event?**

| Event | Fires |
|---|---|
| `PreToolUse` | before the tool executes |
| `PostToolUse` | after the tool executes |
| `PermissionRequest` | when Claude Code is about to ask you for permission |